**Do the Google Sheets add-in and Claude in Chrome show up anywhere in the Compliance API?**

Yes, both are served by the local session endpoints. A local session is one on a user's machine, and these endpoints return its transcript. The products covered are:

- Cowork
- Claude Code
- Claude Science
- Claude for Microsoft 365
- the Claude add-ins for Google Docs, Google Sheets, and Google Slides
- Claude in Chrome

One condition applies: the transcripts are those captured while users are signed in with their Claude Enterprise account. Like the other content endpoints, the local session endpoints serve Claude Enterprise data only, and calling them requires a Compliance Access Key that carries the relevant scope.